Deleting an obsolete plugin succeeds from a housekeeping script at a property management firm, but the step that first lists the plugins to find obsolete ones does not. The developer has been pasting in a hand-kept list as a workaround. The script's Enterprise Admin API key for Claude Enterprise holds only `write:plugins`.

Write and delete scopes on these keys don't cover read endpoints. `write:plugins` uploads plugins and versions, chooses which version members are served, deletes plugins (members' personal plugins included) and changes installation settings. Calling the Plugins API read endpoints takes `read:plugins` too, so the primary owner should select both:

```text
read:plugins
write:plugins
```

The same rule holds for other write and delete scopes, such as `write:members` and `delete:compliance_user_data`. The single exception is `write:ip_allowlist`, which reads the IP allowlist as well as replacing it.